`/performance-report` is the slash command that starts the performance-report skill in Anthropic's Marketing plugin, part of the knowledge-work-plugins GitHub repository. The skill's front matter gives this argument hint:

```
argument-hint: "<time period or campaign>"
```

Typing the command is only one route. The skill is also triggered when a user asks for a marketing report, a performance analysis, campaign results or a metrics summary.